**Q: I'm setting up the Redis-backed Server-to-Server OAuth example from the Zoom plugin. What goes in my `.env` file?**

Five variables. "S2S OAuth with Redis Caching (Production Pattern)", an example in the oauth skill of the partner-built Zoom plugin in the anthropics/knowledge-work-plugins repository, uses this file:

```bash
# .env
ZOOM_ACCOUNT_ID=your_account_id
ZOOM_CLIENT_ID=your_client_id
ZOOM_CLIENT_SECRET=your_client_secret
REDIS_URL=redis://YOUR_REDIS_HOST:6379
PORT=8080
```

The three `ZOOM_` values are what the app uses to request an access token from Zoom. `REDIS_URL` points at the Redis server that caches the token, so replace `YOUR_REDIS_HOST` with your own host. `PORT` is the port the Express app listens on, and the example sets it to 8080.